**Q: Our agents can't do anything important without a person clicking approve. That covers the security side, doesn't it?**

Not according to Anthropic. On the page for its webinar "How Anthropic secures its agents," Anthropic says human approval alone won't catch every case of the three problems that come with giving an agent real access: overreach, hijacking and misuse. Because of that gap, Anthropic begins its agent security from what it calls a harder assumption: "any single layer can fail." Human review still has a place in Anthropic's recommendations, where it is saved for what matters most, but it is one part of a design with several layers.